**If I start Claude Code inside one service's folder instead of the monorepo root, it still picks up the top-level CLAUDE.md, doesn't it?**

Yes. Claude Code automatically walks up the directory tree and loads each CLAUDE.md context file it finds on the way, so root-level context is never lost. Anthropic's article "How Claude Code works in large codebases" actually recommends this practice: initialize in the relevant subdirectory, not at the repo root. The reasoning is that Claude works best when scoped to the part of the codebase that matters for the task. Anthropic acknowledges that this can feel counterintuitive in monorepos, where tooling often assumes root access.